**`account_migration_id` in Compliance API activities**

`account_migration_id` is the tagged ID, such as `amig_...`, that links the Claude Compliance API's activities about migrating a personal Claude account into an organization. The value on an `account_migration_started` record appears again on the `account_migration_completed` or `account_migration_failed` record that closes the migration, when a closing record exists. A failed record matches its start record only if a start was recorded. Retrying later creates a new migration, which receives its own `account_migration_id`.